New to the front office of a roofing company, Tamsin keeps needing lists: which customers exist, which files belong to a job, what reasons were recorded when leads went cold. She wants to know what she can browse through chat.

The Trussi AI plugin, which brings the Trussi roofing CRM into Claude, lists eleven tools whose names begin with "list":

```
trussi_list_calendar_events
trussi_list_company_documents
trussi_list_customers
trussi_list_dead_lead_reasons
trussi_list_job_catalog
trussi_list_locations
trussi_list_production_orders
trussi_list_project_activity
trussi_list_project_comments
trussi_list_project_files
trussi_list_project_supplements
```

By name, they cover calendar events, company documents, customers, dead lead reasons, the job catalog, locations, production orders, and a project's activity, comments, files and supplements. According to the listing, the data she sees is scoped automatically by role and branch.